The Klue connector for Claude, listed in the Claude marketplace for competitive intelligence, win-loss and deal support, includes six tools for working with cards. Four are named for extracting, creating, updating and deleting cards, and two more are named for search and fetch:

```
klue-cards_extract_cards
klue-cards_create_card
klue-cards_update_card
klue-cards_delete_cards
klue-cards_search
klue-cards_fetch
```

All six names begin with the prefix `klue-cards_`.